A Primary Owner on Claude for Education can remove a user's access to the Claude for Education account if necessary. The Primary Owner is the person designated by the university's organization to manage accounts and all associated data, and removing access is one of the powers that comes with the role.